**Naming accounts in Claude Approvals**

An account without write access to the repository never counts in Claude Approvals, even when the policy names it. The construct that names accounts in `.claude/approvals.yml` is called a people list. A single item can stand by itself, and several items go inside brackets:

```yaml
seats:
  - { count: 1, from: acme/payments }
  - { count: 1, from: [ana-acme, acme/security] }
```

Here each `from` value is a people list for a seat set. The other place that takes one is the `findings` key, which controls who may close a classifier's finding.